An online bookkeeping service runs its own server and wants freelancers to log in with their Claude accounts. While filling in the form for signing in with Claude (beta) in the Claude Console, the developer has to pick a client type.

An app with a back end, meaning a server that you run, should be a confidential client. Its back end authenticates the app in one of two ways: with a client secret created in the Console, or with a signed JWT called a client assertion (`private_key_jwt`). The JWT comes from an identity provider such as AWS, Google Cloud, or Kubernetes. Either method is configured on the app's **Client authentication** tab after the app exists.

The choice also affects later options, since only a confidential client can add Linked billing.